Anthropic's Firecrawl case study reports that Claude opened 773 pull requests for Firecrawl through Claude Tag, Anthropic's agent for team channels, starting in late June 2026. As of November 5, the team had reviewed and merged 620 of them, which is about 80% and averages more than 30 merged changes a week. During October alone, Claude opened 310 pull requests through Claude Tag and the team merged 252.